A site foreman types "also check the second-floor drawings" into a construction company's materials-estimate chat, and nothing happens. He types it again. The developer inspects the network layer, finds it healthy, and then spots an earlier moment in the log where the agent asked for permission to run a command and got no reply.

That unanswered request explains the silence. In Claude Managed Agents, a tool call pauses when its tool-use event has an `evaluated_permission` of `ask`, and it stays paused until the client sends `user.tool_confirmation`. When async tools are not in use, the paused call blocks new messages to the session, so the foreman's follow-ups cannot go through.

Waiting does not clear it, because a paused call waits indefinitely. The developer changes the chat backend to send `user.tool_confirmation` for each `ask` event as it arrives.